**Q: I'm planning AI training for leadership. Am I right that our executives can skip becoming prompt engineering experts?**

A: Yes, according to Anthropic's Enterprise AI Transformation Guide. It says different audiences need dramatically different learning journeys, and that executives don't need to master prompt engineering. What they need is strategic context, so that they can make sound investment decisions and understand the competitive implications of AI. Managers are a separate audience. The guide places them in "the critical middle ground," where they translate strategy into daily practice. The nuances of prompt engineering belong in the training of a third group, the power users whom the guide calls AI champions.